# Questions from teams still on the beta Claude Code GitHub Action

**How do we know a workflow needs upgrading?**
Search your workflow files for `anthropics/claude-code-action@beta`. Each match should be updated to v1. Start with the `uses` line, where `@beta` becomes `@v1`:

```yaml
- uses: anthropics/claude-code-action@v1
```

**Where did `direct_prompt` go?**
Its v1 replacement is `prompt`, the input that holds instructions for Claude as plain text or as a skill invocation. If you leave `prompt` out, Claude responds to the trigger phrase instead, which is `@claude` by default.

```yaml
with:
  prompt: "Review this pull request for bugs"
```

**Which flag replaces `custom_instructions`?**
Use `--append-system-prompt`. During the upgrade, CLI options move into `claude_args`, the input that passes arguments to the Claude Code CLI. Claude Code has no flag that shares the `custom_instructions` name, so the instructions follow `--append-system-prompt` inside `claude_args`.

**Our beta workflow only reviews pull requests. Do we need a workflow at all?**
Not necessarily. Code Review, a related product under the Claude Code name, gives automatic review on pull requests with no workflow file to maintain. The Claude Code GitHub Action remains the fit when you want workflow-defined behavior, such as fixing bugs from a comment or automating recurring tasks.

**Where is the complete input mapping?**
The migration guide in the action's GitHub repository lists it.